**Q: Does the S&P Global tear-sheet skill check its arithmetic at the end, once the Word file is done?**

No, the checks come earlier. The tear-sheet skill in anthropics/financial-services enforces arithmetic validation in Step 3b, Calculate Derived Metrics, a dedicated calculation pass that runs before document generation begins. That pass validates margin calculations, growth rates, segment totals, percentage columns and valuation cross-checks. For instance, Claude verifies that "% of Total" columns sum to ~100% and that EV divided by revenue roughly matches a stated EV/Revenue multiple. When a check fails, the skill has Claude attempt a recalculation from raw data, and if the result is still inconsistent, the metric is flagged as "N/A" instead of being published.